**Stored name: when a Claude Tag Bundle records it**

The stored name of a repository is the GitHub name that a Claude Tag Bundle recorded at the last change to the list holding it. It influences whether the Claude Tag API (beta, Claude Enterprise organizations only) accepts a former name. These requests leave stored names as they are:

* One that changes nothing
* One that only removes entries, when the organization stores data outside the US
* One that only removes entries, when the organization uses, might use, or couldn't be checked for a customer-managed encryption key (CMEK)